A recipe-planning app written in C# receives a steady flow of events from its agent session, but the developer only wants the words the agent wrote, ready to show the cook. Reading the message content directly doesn't hand back a string.

In Claude Managed Agents (beta), the agent's reply arrives on the session's event stream as a `BetaManagedAgentsAgentMessageEvent`. Its `Content` is a collection of blocks. Unwrap each block with `.Value`, keep those of type `BetaManagedAgentsTextBlock`, and read `.Text` from each one:

```csharp
await foreach (var e in stream.Enumerate())
{
    if (e.Value is BetaManagedAgentsAgentMessageEvent message)
        foreach (var text in message.Content.Select(b => b.Value).OfType<BetaManagedAgentsTextBlock>())
            Console.WriteLine(text.Text);
}
```

Here `stream` comes from `await client.Beta.Sessions.Events.WithRawResponse.StreamStreaming(session.ID)`, opened before the user message was sent. The `OfType` filter passes over anything that isn't a text block, so the app prints only text.